Claude Sonnet 3.7 System Card is the document that covers Claude Sonnet 3.7, including performance and safety details. Its URL is https://www.anthropic.com/claude-3-7-sonnet-system-card. The word order there differs from the title: the version `3-7` comes ahead of `sonnet`. By contrast, the card for Claude Sonnet 4.5 uses https://www.anthropic.com/claude-sonnet-4-5-system-card, with the version after the family name.